**Q: `/security-review` flagged a few issues in my code. Is it report-only, so I have to go patch everything myself?**

No, the report does not have to be the end of it. After the `/security-review` command in Claude Code has identified vulnerabilities, you can ask Claude to implement the fixes directly. If the review turned up a SQL injection risk in a database query, for example, read the explanation that came with it and then ask Claude to fix that query. Working this way keeps the security review inside your normal development workflow, and it means problems get addressed at the point when they are easiest to resolve.